**install.cmd arguments in Windows CMD**

`install.cmd` is the Claude Code native installer script for Windows CMD, and it accepts a release channel or version number directly after its name. The full command downloads the script, runs it with the argument, and then deletes the file. To install the stable version:

```batch
curl -fsSL https://claude.ai/install.cmd -o install.cmd && install.cmd stable && del install.cmd
```

Put a version number such as `2.1.89` where `stable` appears to install that exact release.